### `truncated`, `totalMatches` and `countIsComplete` in `Glob` output (Python Agent SDK)

`truncated` is a bool in the output of `Glob`, the Python Agent SDK tool that matches files against a glob pattern. It reports whether the results were cut at the 100-file limit. The optional `totalMatches` gives the number of matching files before truncation, and the optional `countIsComplete` says whether that number is exact. When `countIsComplete` is False, `totalMatches` is only a lower bound. These two optional keys require Claude Code v2.1.191 or later.

```python
# Excerpt of the Glob output
{
    "truncated": bool,
    "totalMatches": int | None,
    "countIsComplete": bool | None,
}
```